**I like doing everything in one shell. Can I run Claude Code and `docker compose` in the same terminal where I use `ant` with our self-hosted Claude Managed Agents server?**

Run those two somewhere else. To direct the `ant` CLI at a self-hosted server, you set an environment variable in the terminal:

```bash
export ANTHROPIC_BASE_URL=https://cma.example.com
```

Claude Code and `docker compose` both read that same `ANTHROPIC_BASE_URL` variable, so neither should run in a terminal where it points at your server. Reserve one terminal for the self-hosted server and its `ant` commands, and start Claude Code or `docker compose` from a different terminal where you haven't pointed the variable at the server.